`message.text()` returns the text of a Claude API reply in the Anthropic Rust SDK (beta). Other content is available in `message.content`, which holds the reply's `ContentBlock` values. Matching `ContentBlock::Thinking(block)` exposes `block.thinking`, matching `ContentBlock::Text(block)` exposes `block.text`, and a `_ => {}` arm covers the remaining variants.

```rust
let message = client.messages().create(params).await?;
for block in &message.content {
    match block {
        ContentBlock::Thinking(block) => println!("Thinking: {}", block.thinking),
        ContentBlock::Text(block) => println!("{}", block.text),
        _ => {}
    }
}
```